**Does Claude Code reread SKILL.md on every turn after I invoke a skill?**

No. At invocation, whether by you or by Claude, the rendered `SKILL.md` content enters the conversation as a single message and remains there through later turns. Claude Code doesn't re-read the file on those turns. For skill authors, that means guidance which should hold for an entire task is best phrased as standing instructions, not as steps to perform once.

Only the instructions persist this way. The skill's `allowed-tools` grant, the frontmatter field that lets Claude use listed tools without asking for approval, doesn't share that persistence. In the main conversation, the grant clears when you send a message after the invoking turn ends.